`access_transparency_enabled` is a true/false setting in the response of `GET /v1/compliance/organizations/{organization_id}/settings`, the effective organization settings endpoint of Anthropic's Compliance API. It tells whether Access Transparency is on for the whole organization. A false value does not rule the feature out everywhere, since Access Transparency can still be on for individual workspaces. This setting and the HIPAA compliance setting are always included in the response.